**Is there a Claude API webhook event for a session that requires action?**

*I'm just starting with sessions and Claude API webhooks. Is there an event for a session needing action, and what other basic session events exist?*

The one you're after is `session.requires_action`. It belongs to a group of session event types in the Claude API's beta webhooks that also includes `session.created`, `session.pending`, `session.running`, `session.idled`, `session.archived` and `session.deleted`. Each of these seven carries `session_id`, the ID of the session that triggered the event. They aren't the only names starting with `session.`, since there are status events like `session.status_idled` and thread events like `session.thread_created` as well, so match on the full name. In Python:

```python
data = payload["data"]
if data["type"] == "session.requires_action":
    print("check session", data["session_id"])
```